**Q: I'm writing my own MCP implementation. What counts as the source of truth for the protocol, the guides on the website or something else?**

Treat the specification as the authority. Version 2026-07-28 of the Model Context Protocol (MCP) specification defines the authoritative protocol requirements, and those requirements are based on a TypeScript schema. You can find that schema in the `modelcontextprotocol/specification` repository on GitHub, at the path `schema/2026-07-28/schema.ts`.

The site modelcontextprotocol.io is where to go for implementation guides and examples. For the question of what the protocol requires at version 2026-07-28, rely on the specification and the `schema.ts` file that underlies it.